**Replacing an older labeled choice list**

Reviewing a colleague's paint-ordering server, Anders finds a color picker written as two parallel lists, one of codes and one of labels:

```json
{
  "type": "string",
  "enum": ["#FF0000", "#00FF00"],
  "enumNames": ["Red", "Green"]
}
```

In the Model Context Protocol (MCP), specification 2026-07-28, this is `LegacyTitledEnumSchema`, a field type for form-mode `elicitation/create` requests, in which a server asks the user for input through the client. It has `type: "string"`, a required `enum` string array, and optional `enumNames`, `title`, `description` and `default`. The `enumNames` field supplies display names for the enum values and is non-standard according to JSON Schema 2020-12. The interface will be removed in a future version, and `TitledSingleSelectEnumSchema` should be used instead. Anders rewrites the field so that each value sits beside its label:

```json
{
  "type": "string",
  "oneOf": [
    { "const": "#FF0000", "title": "Red" },
    { "const": "#00FF00", "title": "Green" }
  ]
}
```